**What's the safest way to configure dynamic workflows on day one of self-hosted Claude Managed Agents 0.20.0?**

Turn them off until you've decided to stay on 0.20.0. That release enabled dynamic workflows by default, and after the first workflow run, your only rollback is restoring a backup, which loses everything written since. Nobody has to request that first run: an agent whose `multiagent` type is `multiagent_20261001` can start one on its own, and a run can start up to 1,000 agents.

Set `workflows.enabled` to `false` in the new release's server settings. These go under `server.config` in the server values file on Kubernetes, or in `compose.config.yaml` on Docker Compose. Don't add it to the old release's files, because the old release doesn't start with a setting it doesn't support. If you leave workflows on, limit what a run spends.